In a Go tool that tests a translation pipeline, a developer wants one part of a Claude API request to carry a bare number where the SDK's type is a struct. A plain `12` can't be assigned to a struct type, and he is thinking of forking the type definitions.

The Anthropic Go SDK's generic function `param.Override` sends a custom value instead of a struct. The type parameter names the struct type being replaced, and the argument is the value that goes out in its place. Here `anthropic.FooParams` is a placeholder for the real struct type:

```go
// Send a number instead of an object
custom := param.Override[anthropic.FooParams](12)
```

The general form is `param.Override[T](any)`, and it lives in `github.com/anthropics/anthropic-sdk-go/v2/packages/param`. If the goal were to change or add individual keys in a request body, the request struct's `.SetExtraFields(map[string]any)` method would fit, with trusted data only.